**Tracing key changes through `GET /v1/compliance/activities`**

Renaming an admin API key, activating it or deactivating it all produce the same activity type in the Claude Compliance API feed: `admin_api_key_updated`. Creating an admin API key is recorded as `admin_api_key_created`, and deleting one as `admin_api_key_deleted`. A separate type without the `admin_` prefix logs the creation of a new API key, and that type is `api_key_created`.

```
GET /v1/compliance/activities?activity_types[]=admin_api_key_updated
```